**Worked example: reworking an existing deck with the Beautiful.ai plugin**

Suppose a project lead has a Beautiful.ai deck from an earlier meeting and wants to reuse it for a new audience. The example is hypothetical, and each capability in it comes from the listing for the new Beautiful.ai plugin in the Claude marketplace on claude.com.

The lead still has the old Beautiful.ai connector connected, so that comes first. The plugin's listing tells users to disconnect the old connector, and the stated purpose is to avoid duplicate tools.

With the connector removed, the lead turns to the deck. It does not need to be rebuilt, because the plugin works on decks a user already has as well as on ones it has just made. In the chat, the lead asks for the opening slide to be rewritten and for a new slide to be added on next steps. Later requests ask the plugin to redesign a crowded slide, add an image to another, and restructure the deck so that the conclusions come earlier. Rewriting, adding and redesigning slides, adding images and restructuring are all edits that the listing names.

By the listing's account, the plugin also checks how each slide renders and fixes what looks wrong.

Once the revision is done, the lead exports the deck to PowerPoint. The Beautiful.ai plugin would equally allow an export to PDF, sharing the deck, or opening it in the editor.